**`get pods` output after a Helm tunnel stop**

`kubectl -n mcp-tunnel get pods` ends the Helm stop sequence for a compromised Claude Enterprise MCP tunnel and reveals whether the stop commands need another run.

```bash
kubectl -n mcp-tunnel get pods
```

Two kinds of pod may stay. The `mcp-tunnel-setup` pods of a failed setup Job can remain until the stored credentials are deleted. With Argo CD, finished pods of the `mcp-tunnel-cert-renew` CronJob can remain too. Any other tunnel pod in the list means running the stop commands again.